**Decision guide: how to stop work in a Claude Managed Agents session with async tools**

With async tools (beta, header `managed-agents-2026-04-01`), an agent can have several scripts open, each with open tool calls. The right way to stop work depends on its scope and on how certain the stop must be.

**One custom tool call that your code is running.** Halt the work yourself, then send a `user.custom_tool_result` event marked as an error with `is_error` set to `true` (`isError` for Java and PHP, `IsError` for C# and Go). State in the text that you stopped the call and whether the outcome is known to you. Only the calling script gets the error. The other scripts continue.

**A custom tool call that still waits for your confirmation.** Deny it. A result is the wrong response for a call in this state.

**One script on the primary thread, where a request is enough.** Send a `user.message` asking the agent to end it. The agent can list the open scripts of that thread and end one, after which the server closes that script's open calls. The message itself ends nothing: except after some stops, a message doesn't close a call or end a script, and it never counts as allowing or denying a call. The agent might not act on the request.

**A script that must end.** Send a `user.interrupt` event. It is broader than a request, because it ends every open script on the threads that it reaches and closes the open calls of those scripts.